**Q: So I'm trying out async tools in Claude Managed Agents, hoping to watch the agent write a release note while my fake deploy is still going. The deploy keeps finishing first, though. Can I get the draft earlier?**

A placeholder that sleeps for only 2 seconds can return before the agent has written the draft. Lengthen the sleep in your Python stand-in to 60 seconds:

```python
import time

def run_deploy(tool_input: dict[str, object]) -> str:
    time.sleep(60)  # was 2
    if "branch" not in tool_input:
        raise ValueError("branch is required")
    return "Deployed to staging."
```

Then create a new session with async tools turned on, put its `sesn_` ID in `session_id`, and rerun the program. The longer wait gives the draft time to show up ahead of the deploy result. Managed Agents is in beta.